**`SKILL.md` requirements in the MCP Skills extension**

`SKILL.md` is the instructions file of a skill. When served through the Model Context Protocol (MCP) Skills extension, it MUST begin with YAML frontmatter containing `name` and `description`. The final segment of its parent directory's path MUST also match `name`. The file at `skill://code-review/SKILL.md` begins like this:

```markdown
---
name: code-review
description: Review code using the team's checklist.
---
```

Its parent directory ends in `code-review`, the same value as `name`.